A 3L picking up an unfamiliar elective has no notes yet and asks for twenty cards anyway. She may get fewer, and some may carry a warning. The flashcards skill in the law-student plugin (anthropics/claude-for-legal) calls this confidence discipline.

When cards are built from material the student provides, such as an outline, notes or a casebook excerpt, the question and answer come from that material. When they come from Claude's own knowledge with nothing supplied, the skill tells Claude to flag every card stating a rule it isn't fully confident of:

```
[VERIFY: rule — confirm against source]
```

She should check those before adopting them as learning targets. In areas Claude doesn't know well, the skill instructs it to generate fewer cards rather than invent, reasoning: "Better to have 8 good cards than 20 where 5 are wrong."